"Bootstrap and auth" is the first group in the Electron Meeting SDK module map of the partner-built Zoom plugin for Claude, found in the GitHub repository anthropics/knowledge-work-plugins. It holds three modules, `zoom_electron_sdk`, `zoom_auth` and `zoom_meeting`. The map gives each one as a file name of the form `module-<name>.md`:

```
module-zoom_electron_sdk.md
module-zoom_auth.md
module-zoom_meeting.md
```